An attendee running an agent in the Claude Agent SDK workshop may see a company, a person or a service come back in a tool result and wonder whether it exists. It does not. The tools in this Python repo, anthropics/agent-sdk-workshop, read static JSON instead of calling external APIs, and every company, person and service named in that JSON is invented. Keeping all such entities fictional is a hygiene rule for the repo's mock data.